The onboarding flow for customers who apply to Anthropic is the alternative route into Enterprise Frontier Safeguards (EFS) on Claude Platform. It is for a platform that Anthropic has told that its customers apply directly. This flow stands in for steps 1–3 of standard onboarding: checking eligibility, creating and marking the user profile, and waiting for approval. A platform on this route has no need for Anthropic's eligibility list or the matching script.